Find Funding is the part of Maryland Community Compass, the State of Maryland's free neighborhood development platform, that collects funding programs. It aggregates thousands of federal, state, and philanthropic programs from more than 100 sources. The programs span grants, loans, tax credits, and technical assistance. The platform's Claude marketplace listing calls it "One of the most comprehensive databases of public and private funding in Maryland."